**Q: What's SuperMe in the Claude marketplace? Something built into Claude?**

SuperMe is a connector, meaning an outside service that you add to Claude, and it has its own listing in the Claude marketplace with an "Add to Claude" button. The listing sums up its purpose in one line: "Ask people who've been there, get multiple perspectives, and make better decisions about your work." So the idea, in the listing's framing, is to reach people who have already dealt with a situation like yours, hear from more than one of them, and use those views when deciding what to do at work.